**Q: Our finance analyst needs spend reports by cost code, and our ops lead wants to maintain the code lists. Does everyone have to be an Owner?**

No. In Claude Enterprise, project tags (labels that attribute spend to your own codes) can also be handled through custom roles.

- **Creating tags and managing their values:** Primary Owner, Owner, or a custom role with Owner access or with Tags set to "Can manage." That last option suits your ops lead.
- **Viewing spend by tag:** Primary Owner, Owner, or a custom role with both Analytics view and Billing view access. Your analyst can use that role and go to Organization settings > Spend > Usage > Spend by tag.
- **Creating API keys:** the Primary Owner only.